# Scenario Analysis: User-Supplied Extras in a Java Gateway to the Claude API

Consider an internal gateway built on the Anthropic Java SDK. A proposal suggests letting any caller submit name-value pairs that the gateway copies onto each Messages request as extra headers.

**The mechanism involved.** The builder of a params class such as `MessageCreateParams` has three methods for undocumented parameters, meaning those with no typed builder method. Each has an accessor on the built object:

- `putAdditionalHeader()` is read with `_additionalHeaders()`.
- `putAdditionalQueryParam()` is read with `_additionalQueryParams()`.
- `putAdditionalBodyProperty()` is read with `_additionalBodyProperties()`.

**What could go wrong.** A caller's value can replace one that the client sets itself, a header for example. If the gateway has already set the same name on the builder, the SDK can send both values. These behaviors are why every `putAdditional` method should be given trusted data only, and arbitrary caller input doesn't qualify.

**The revised approach.** The gateway hard-codes its extras. Headers and query parameters go in as plain strings, while a body property is wrapped in a `JsonValue`, the SDK's class for raw JSON:

```java
MessageCreateParams params = MessageCreateParams.builder()
    .maxTokens(1024L)
    .addUserMessage("Hello, Claude")
    .model(Model.CLAUDE_OPUS_5_6)
    .putAdditionalHeader("Secret-Header", "42")
    .putAdditionalQueryParam("secret_query_param", "42")
    .putAdditionalBodyProperty("secretProperty", JsonValue.from("42"))
    .build();
```

**A second entry point.** Nested classes have their own version. On `com.anthropic.models.messages.Metadata`, the call is `Metadata.builder().putAdditionalProperty("secretProperty", JsonValue.from("42")).build()`, and `_additionalProperties()` on the built `Metadata` object returns what was added. Since `putAdditionalProperty()` belongs to the same family, the gateway keeps caller input away from it as well.